Claude Desktop on third-party (3P) is Claude Desktop with inference handled by a provider the organization configures. For a HIPAA-compliant solution on Google Cloud's Agent Platform or Amazon Bedrock, the organization takes two steps. It makes sure a business associate agreement (BAA) is in place with its cloud service provider, and it reviews any MCP servers for HIPAA compliance before connecting them. On Google Cloud's Agent Platform, note also that turning on data sharing for a Claude model gives Anthropic access to that model's prompts and responses.